**Q: Zoom plugin, Video SDK Android preflight runbook: what order do the checks go in?**

The runbook, part of the partner-built Zoom plugin in `anthropics/knowledge-work-plugins`, starts with five confirmations and then adds two diagnostic tools:

1. Confirm the integration surface, meaning a Video SDK custom session flow for Android and not Meeting SDK.
2. Confirm the required credentials.
3. Confirm the lifecycle order, from initialization through the active session.
4. Confirm event and state handling.
5. Confirm cleanup and upgrade posture.
6. Run the quick probes, which are short tests of joining, media and rejoining.
7. Use the fast decision tree, which links a symptom to its likely cause.

The whole sequence is meant to be run before deep debugging.